**Q: I've built NLP pipelines for years and I'm used to swapping components. Can a trained language model such as Claude be given a different tokenizer, or have words added to its vocabulary?**

No. A tokenizer's vocabulary, meaning the set of unique token IDs it can produce, is baked into the model and cannot be changed after the model is trained. This is why any specific model is said to be "locked to a tokenizer." Text reaches the model as tokens, chunks of text represented by numerical IDs, so the IDs are what it learned from. To use an illustrative pairing, the model only ever learned what token 4062 means, not what the word "quick" means. Its knowledge is attached to the IDs of the tokenizer it was trained with.